**Building a Rust tool result that needs `status`**

An async-tools result for Claude, meaning one that reports a call's state through `status`, has to leave `is_error` unset. In the Rust SDK, the construction that does this is `call.result("...").status(...)`, for example with `ToolResultBlockParamStatus::Running` for a call still in progress. The helper to avoid in that case is `error_result()`, since it turns on `is_error` and a Messages API `tool_result` block may not combine that with `status`.